# Runbook: removing a secret, personal data or injected text from a Claude conversation

Use this when a stored Claude API conversation holds a secret, personal data you must delete, or a tool result with injected instructions. Preserved thinking normally rewards leaving history untouched, because replayed `thinking` blocks are checked against the conversation before them. Safety and privacy come first, so in this case the history is edited and the thinking is given up.

1. **Find the first place the text appeared.** Step 5 depends on it.
2. **Remove a secret or personal data everywhere.** That covers each message and summary holding it, plus `system` and `tools`.
3. **Check compaction blocks.** If one contains the text, delete the block and start from a summary of your own.
4. **Neutralize an injected tool result.** Replace the content with a short note. The `tool_result` block itself stays, since its `tool_use` needs one.
5. **Delete the thinking.** Remove every `thinking` and `redacted_thinking` block after the first appearance. When the text was in `system` or `tools`, remove all of them. Any block can repeat the text, and you can neither read nor edit what is inside.
6. **Review actions after an injection.** Go through the tool calls made since that result and undo what you need to.

**Why `"drop_block"` cannot replace step 5.** Setting `prefix_mismatch_behavior` to `"drop_block"` keeps requests succeeding, but the blocks remain in the stored history.

**Afterwards.** A later audit of history edits should not treat this removal as a finding to undo. Routine redaction is different: if the harness regularly redacts turns it has already sent, change it to redact before the first send.